Counting tokens and sending a message are authorized independently on Claude Models on Google Cloud (Anthropic managed), and of the predefined IAM roles only `roles/claude.user` and `roles/claude.admin` allow either action. A call to `POST /v1/messages/count_tokens` is checked against its own permission, `messages.countTokens`. For the route that sends a message, `POST /v1/messages`, the required permission is `messages.create`.